"Research growth drivers" is the third part of the Industry Analysis step (Step 5) in Task 1, Company Research, of Anthropic's initiating-coverage skill, part of the equity-research plugin in the financial-services repository. It calls for four things: the historical market growth rate, the projected growth rate for the next 3-5 years, key trends that are accelerating or decelerating growth, and technology changes that are affecting the industry.